**Scope of a claude.ai import into Claude Desktop on 3P**

A claude.ai import copies history from claude.ai into Claude Desktop on third-party (3P), the mode in which the desktop app works with an organization's own inference provider. The export behind the import holds only the importing person's data: their own conversations, projects, and memory. Content that belongs to other members of the same claude.ai workspace is not included.